**Do I have to send `anthropic-version` when I update an org member's role? I thought it was mandatory here.**

For the Claude API's beta Update User endpoint, `POST /v1/organizations/users/{user_id}`, the `anthropic-version` header is optional. It is a string header, and Anthropic's example request for this endpoint does include it, with the value `2026-10-21`. To send it the same way with curl, add this flag to the command:

```bash
-H 'anthropic-version: 2026-10-21'
```

That example request also sets `Content-Type: application/json` and an `Authorization: Bearer` header carrying the API key, along with a JSON body that holds the new `role`.